If a teammate pushes new commits after a self-hosted Claude Managed Agents session has started, the agent's copy of the repository in the sandbox won't pick them up through the server. Bringing the copy up to date requires instructing the agent to fetch the newer commits, because the self-hosted server doesn't refresh a session's clone.